**Whose permissions and whose name apply in a channel task**

Suppose Claude, working in a Slack channel, checks with you first, opens nothing beyond what your own account is allowed to see, and logs the work under your name. That pattern shows it is using your personal connectors, the calendar, email or other tools you added to your claude.ai account. In Claude Tag, those connectors never give Claude wider reach than you have yourself.